A new sign-up for a Zoom webinar can be received over WebSockets with the person's `email`, `first_name`, `last_name`, `id` and `join_url`, grouped in an object called `registrant`. The webinar itself is identified beside it by `id` and `uuid` inside `payload.object`. The Zoom plugin, a partner-built Claude plugin in the knowledge-work-plugins repository, documents this event in its WebSockets reference under the name `webinar.registration_created`.